While setting up a shared workstation for a community radio station, Ines reached a configuration field asking for a key and did not know where to find one. She was installing Firefox Control, a Claude marketplace plugin that gives AI assistants access to Firefox tabs, history and page text. Its listing gives the order of steps. First, install the Firefox add-on from https://addons.mozilla.org/en-US/firefox/addon/browser-control-mcp/. Next, look at the add-on's settings page, which opens automatically, and copy the secret key shown there. Finally, paste that secret key into the Firefox Control extension's configuration. Ines had started from the wrong end: the key comes from the add-on's settings page, so the add-on has to be installed first.